**Q: What actually happens when I ask Prophecy DataGPT a question? An example would help.**

Prophecy gives one for its Claude plugin. A user asks, "Which regions are behind on pipeline this quarter?" In Prophecy's description, DataGPT pulls CRM exports and warehouse tables, cleans and matches the records, and applies the user's rules. It then returns the answer together with the visual workflow behind it.

From there the user has three options. They can inspect any step of the workflow, open the code, or say in plain language what should change.